**Q: A colleague in my lab told me HistoPLUS, the agent you reach through Owkin's connector in the Claude marketplace, is just a cell counter. Is counting all it does?**

No, Owkin's Claude marketplace listing describes more than counting. HistoPLUS, the agent that the Owkin connector currently powers, works from H&E slides in the TCGA database, and the listing names three things researchers can use it for. Quantifying distinct cell types is one, which is likely the part your colleague had in mind. A second is analyzing complex spatial tumor microenvironments. The third is validating hypotheses through cohort-level survival analysis. All three uses are Owkin's own account of what the agent offers.